**Q: Minimum inputs for a Binder Gauntlet run?**

The guide for Binder Gauntlet, Anthropic's Claude Code skill for designing de novo miniprotein binders, marks three inputs as required:

1. **The target domain sequence and boundaries**, given as a UniProt accession, a residue range and a FASTA file.
2. **Experimental structures containing the domain**, as mmCIF or PDB files from the Protein Data Bank.
3. **`TOOLS.md`**, a one-page Markdown file that states where the GPU work runs and how to call each tool.

Everything else is recommended (a reference panel and a target alignment) or optional (a counter-target and a few sentences on what you already know).